**We're embedding Zoom meetings in our Windows app and our designers want a fully branded look. My plan is to build the custom interface from day one. Is that the recommended order?**

It is the reverse of what the Zoom plugin's Meeting SDK Windows runbook advises. The runbook, part of a partner-built Claude plugin, says to choose the default/full UI first, then move to a custom UI after join/start is stable. In practice, you get joining and starting meetings working reliably with the default interface before the custom work begins. The same step of the runbook adds a warning about wrapper platforms: Web, React Native and Electron require extra runtime and bridge checks.